`stop_reason` is a field on `SDKResultSuccess` and `SDKResultError` in the Claude Agent SDK for TypeScript. Added in version 0.2.31, it indicates why the model stopped generating, and it exists on both the success and the error result types. Version 0.2.75 improved error messages as well: when the Claude Code subprocess returned an error result, the SDK began surfacing the actual error text instead of the generic "process exited with code 1".